**A new hire backed out before their start date. We'd already invited them to Claude Enterprise, but searching members by their email returns nothing. Nothing to clean up, then?**

There is still the invite. A person who hasn't joined your Claude Enterprise organization isn't a member, so the Admin API's member lookup by email finds no one and there's no user to remove. List the organization's invites, find the one for that address with `pending` status, and withdraw it.

Listing invites needs the `read:members` scope, and withdrawing one needs `write:members`. On plans with a finite seat pool, a `pending` invite holds a seat, and withdrawing it or letting it expire frees that seat.